Rashid looks after source control at a company with repositories on github.com and on its own GitHub Enterprise server. A Claude Code session working only on github.com projects also queries the Enterprise server, and he wants to know which route that call takes.

In a session that uses Anthropic-managed git, the git access claude.ai sets up for a session, the self-hosted Agent Proxy relays GitHub traffic. It decrypts the session's requests to github.com, which serves git, and to GitHub's API, upload, and archive hosts. These can include requests to a GitHub Enterprise host your organization has registered with Claude, even in a session whose repositories are all on github.com. The proxy sends each of those requests to Anthropic whole, and Anthropic makes the request as the session's GitHub identity. If Rashid's server is registered with Claude, the call can be relayed.